**`programs.efs`: field names, empty values and causes**

`programs.efs` is the user profile field for a customer's Enterprise Frontier Safeguards (EFS) status, and C# and Go call it `Programs.Efs`. Its empty value is `null`, which some SDK languages express in their own way:

| Language | Empty value |
| --- | --- |
| Python, Rust | `None` |
| Ruby | `nil` |
| Java | `Optional.empty()` |

The field is empty if your organization isn't set up for programs or if the customer isn't marked as eligible.